The webinar "How Cursor is pioneering new coding frontiers with Claude Opus 4" includes live demos as part of its technical deep dive. These demonstrations show advanced planning and coding carried out in Cursor, an AI code editor, with Claude Opus 4 as the model. The webinar is available on demand through claude.com and features speakers from both Anthropic and Cursor.